Microsoft Foundry is the uncertain case for requests that carry `input_transformations` or `thinking.block_binding`, as support there is unconfirmed. The other four platforms (Vertex AI, Amazon Bedrock, Claude Platform on AWS and the Claude API) accept them in beta under `thinking-binding-controls-2026-08-01`. An application should be ready to use strip-and-retry on any platform that rejects the header. The two settings together are Claude's thinking block-binding controls.